Microsoft Foundry's fast mode for Claude works through deployments rather than a request field. Three model IDs provide it: `claude-fable-5-2-fast` for Claude Fable 5.2, `claude-mythos-5-2-fast` for Claude Mythos 5.2 and `claude-opus-5-5-fast` for Claude Opus 5.5. A request sent to a deployment of one of them gets the higher output tokens per second because the deployment determines the speed, and the request should not include `speed`.